**Scanning code that isn't on ordinary GitHub**

After an acquisition, Wen's company keeps its core product on a GitHub Enterprise Server (GHES) instance, while the acquired team still works in GitLab. As platform engineer, she wants vulnerability scanning for both and wonders whether she has to migrate anything.

Claude Security, a beta feature of Claude.ai for Claude Enterprise accounts, can scan repositories in both places, with different prerequisites.

For GitHub Enterprise Server, there are two conditions. The Claude GitHub App has to be installed on the GHES instance, and that instance must already be connected to Claude Code in the cloud.

For other Git providers, such as GitLab or BitBucket, Wen needs each repository's address and an auth token. She creates the auth token for the repositories she plans to add and has it ready, along with the addresses, before adding them.